**Q: Our CRM connector is pretty limited. What does prospect intake do if it can't attach files, or can't create contacts?**

The prospect-intake skill in Anthropic's Claude for Financial Advisors plugin has a fallback for each case, and both appear in the summary that Claude shows you before writing anything to the CRM.

Where the CRM's tools can't attach a file, the summary proposes a note on the contact or opportunity instead. That note names the three files (the Prospect Summary, the Analyst Handoff and the What-to-Expect Memo) and says where they are saved. It contains none of the line items from the Analyst Handoff, the internal document for the firm's analysts.

Where the tools can't create a contact, the summary says so and the files are handed back to you.